Whether a second agent can spot something the main support agent overlooked is a question that Anthropic's agent-sdk-workshop customer-support breakout asks participants to test for themselves. They run the exercise with `./workshop breakout customer-support`, add a sub-agent, and see if it catches anything the main agent missed. On the breakout's validation checklist, this experiment appears as adding the `verifier` sub-agent.